**Q: What's the Asana agent that watches renewals? What does it read and produce?**

It is called At-Risk Renewal, an AI teammate (Asana's term for its AI agents) that Asana's customer experience organization built in Asana. Anthropic's September 29, 2026 article on Asana says it reads every at-risk renewal task across the global portfolio, including each customer success manager's updates, status notes and comments. From that material it generates a structured daily digest. The digest is organized into three buckets: positive momentum, negative momentum and recommended follow-ups.